**We'd like our gateway to insert a company instructions block at the start of the `system` array on Claude Code requests. Any side effects?**

Yes. Claude Code puts a short attribution block (client name, version, and a conversation-derived fingerprint) first in `system`, and `api.anthropic.com` strips it only when it arrives unchanged in that first position. Once your gateway adds a block ahead of it, or moves an existing block there, the model sees the attribution block and it gets included in the prompt cache key.

Forward the `system` array exactly as you received it, with the attribution block still first. If reshaping system content is unavoidable, set `CLAUDE_CODE_ATTRIBUTION_HEADER=0` on the client so the Claude Code CLI leaves the block out.